# How to Get a Zoom Web Component View Embed to a First Join

These steps follow the preflight runbook for Meeting SDK Web Component View in the Zoom plugin, which is kept under `partner-built/zoom-plugin` in Anthropic's knowledge-work-plugins repository.

**Step 1. Identify the surface.** Make sure the project embeds the meeting through the Meeting SDK's Web Component View. A project that has only a REST `join_url` is not on this path. If the app runs on a wrapper platform (the runbook names Web, React Native and Electron), plan for additional runtime and bridge checks.

**Step 2. Begin with the default UI.** The runbook advises choosing the default, full UI first. A custom UI comes later, once joining and starting meetings is stable.

**Step 3. Gather credentials.** Three groups are required:

- the Meeting SDK app credentials, meaning the Client ID and Secret;
- a Meeting SDK signature/JWT, generated on the backend;
- the meeting identifiers, `meetingNumber` and password, along with a ZAK for host start flows when one is needed.

**Step 4. Run the lifecycle in order.** The runbook gives four stages:

1. Initialize the SDK and register event handlers.
2. Authenticate the SDK session or token.
3. Join or start the meeting or webinar with credentials that suit the user's role.
4. Handle in-meeting events and updates to network and media state.

In this sequence, event handlers are registered in the first stage, ahead of authentication, and authentication comes ahead of the join or start call. The third stage is where role matters: the credentials must be appropriate to the role, and the ZAK from Step 3 belongs to flows in which a host starts the meeting.